**Two times come with each Managed Agents webhook, one in a header and one in the JSON, and they don't always match. Which is the real one?**

Both are real, and they measure different things. The payload's top-level `created_at`, for example `"2026-03-18T14:05:22Z"`, is when the event occurred. The `webhook-timestamp` header is when this particular delivery attempt was made.

Anthropic stamps the header anew on each attempt. The reason is the freshness check in the SDK's `client.beta.webhooks.unwrap()`, which rejects payloads more than about five minutes old. With a fresh stamp, a retried delivery still passes. If you record when a Claude Managed Agents session changed state, store `created_at`. Hand the headers to `unwrap()` untouched so that it can verify the delivery.